**Get Cost Over Time (Legacy)**

Get Cost Over Time is one of the cost endpoints in the Claude platform's beta organization Analytics API. It lives at the `cost_report` path and takes a GET request:

```
GET /v1/organizations/analytics/cost_report
```

Its result is cost in USD over time across a date range. The endpoint is marked Legacy. It is separate from Get Cost By Dimension, at `/v1/organizations/analytics/cost`, which breaks cost out by dimension.